**Branching on status or error code in Go without exception classes**

Developers who arrive from Python or Java look for one class per Claude API status, and the Go SDK has none. Branching happens on a single value instead. A 429 is recognized by `apierr.StatusCode == http.StatusTooManyRequests`, and one specific cause by matching `apierr.ErrorCode()` against that code's constant, such as `anthropic.ErrorCodeEnforcedSpendLimitReached`. Both checks need `apierr` populated first, which `errors.As()` does whenever the API sent back an error response. The type behind it all is `*anthropic.Error`.

```go
func isTooManyRequests(err error) bool {
	var apierr *anthropic.Error
	return errors.As(err, &apierr) && apierr.StatusCode == http.StatusTooManyRequests
}
```